**Recording a tool call and its answer in Claude API history**

After your code runs a tool, the history gains the request first and the answer second. What the model said, including its `tool_use` blocks, goes in under the `assistant` role. What the tools returned follows under the `user` role as `tool_result` blocks. The follow-up request carries this longer history plus the tool definitions once more. These two appends and one new request close each agentic loop iteration. The Python SDK example uses `claude-opus-5-6`; `tool_results` is the list of result blocks, `tools` the definitions, and `client` the Anthropic client.

```python
messages.append({"role": "assistant", "content": response.content})  # first
messages.append({"role": "user", "content": tool_results})  # second

response = client.messages.create(
    model="claude-opus-5-6",
    max_tokens=1024,
    tools=tools,  # sent again
    messages=messages,
)
```